**The `WWW-Authenticate` challenge Claude expects**

The `WWW-Authenticate` challenge is what a lazy-authentication MCP server returns when Claude calls a protected tool without a valid token. It looks like this:

```http
HTTP/1.1 401 Unauthorized
WWW-Authenticate: Bearer error="invalid_token", error_description="Authentication required for this tool", resource_metadata="https://example.com/.well-known/oauth-protected-resource/mcp", scope="orders:read"

{"error":"invalid_token","error_description":"Authentication required for this tool"}
```

The signal is carried by two things, the `401` status and the `WWW-Authenticate` header. The JSON body repeats the error and its description but is advisory only.